**How many tools ship in `agent_toolset_20260401`, and what are their exact names? I need the strings for my config.**

Eight. The prebuilt toolset in Claude Managed Agents, `agent_toolset_20260401`, provides:

| Name | Purpose |
|---|---|
| `bash` | Runs bash commands in a shell session |
| `read` | Reads a local file |
| `write` | Writes a local file |
| `edit` | Replaces strings in a file |
| `glob` | Matches files by glob pattern |
| `grep` | Searches text by regex pattern |
| `web_fetch` | Fetches content from a URL |
| `web_search` | Searches the web for information |

These strings are the values for `name` in the toolset's per-tool `configs` entries. Adding the toolset with nothing but its `type` enables all eight, including the two web tools.